**Q: What actually ties a span on the Claude API side to the trace in my Go program? Is there some header involved, and do I get it for free?**

The link is the `traceparent` header, and in Go it takes one line of setup. That header is what lets Claude API spans join your trace. The Anthropic Go SDK sends it only when a propagator is registered, a propagator being the OpenTelemetry component that writes trace context into outgoing headers. OpenTelemetry for Go registers no propagator by default, so your app must do it:

```go
otel.SetTextMapPropagator(propagation.TraceContext{})
```

`propagation.TraceContext` comes from `go.opentelemetry.io/otel/propagation`, and `otel` is `go.opentelemetry.io/otel`. If the call is missing, the SDK's requests carry no `traceparent` header and API spans cannot join the trace.